**Defining an enum for `purview_sensitivity_labels.type`. Full list of values?**

Four are documented: `found`, `unreadable`, `not_applicable`, and `not_checked`. In the Claude Compliance API, this field says whether Anthropic read the file's Microsoft Purview sensitivity labels, a beta feature for Claude Enterprise organizations. Don't let an unfamiliar value break parsing. Handle anything outside those four as `not_checked`, as in this Python helper:

```python
KNOWN = {"found", "unreadable", "not_applicable", "not_checked"}

def label_status(labels_obj):
    t = labels_obj["type"]
    return t if t in KNOWN else "not_checked"
```

The whole `purview_sensitivity_labels` object can also be absent or `null`, meaning Anthropic recorded no answer. Check for that case before calling the helper.